A user installing a local Model Context Protocol (MCP) server with one click can notice that the command asks for elevated privileges and turn it down, because the client's consent dialog displays the command and its arguments before anything runs. If consent is denied, the client must not proceed. This is the protection against privilege escalation described in SEP-1024, created 2025-07-22, which cautions that approval of a malicious command remains possible. SEP-1024 has Final status, so protocol changes since finalization belong to the current specification and its changelog.